A Canva Pro or Teams user who wants a new design based on an existing template cannot have it copied through a single API call, because no direct "copy template" endpoint exists for those tiers, according to Anthropic's canva-creator reference. The workaround searches with `GET /designs?ownership=any&query={template name}` and asks the user to confirm from the top 3 results. A blank, correctly sized design is then made with `POST /designs` and `asset_type`, along with a description of the manual updates left to do in Canva. The canva-creator skill in the small-business plugin calls this design copy.